An event planner has just spent half an hour talking through a conference schedule with Claude. The plan is good, but it sits in a chat that his colleagues will never see, and they need assignments and dates they can act on.

The Asana interactive connector in Claude turns chats into projects, tasks and timelines that a team can see and execute in Asana. Anthropic introduced it on January 26, 2026 as part of interactive connectors, which use MCP Apps to show work tools inside the conversation. The planner can build the project timeline there and update it too, without moving to another tab. Apps are connected at claude.ai/directory, under the "featured" section.